**Required and optional members when parsing a billing token response**

A parser for Claude Platform OAuth (beta) token responses on a `billing:attribution` connection can expect four members from either grant and should treat three as optional. A refresh of a connection approved with `offline_access` has this shape, with no connection ID:

```json
{
  "access_token": "<access token>",
  "token_type": "Bearer",
  "expires_in": 3600,
  "scope": "workspace:inference",
  "refresh_token": "<new refresh token>",
  "refresh_token_expires_in": 31000000
}
```

`expires_in` never exceeds `3600` seconds. Without approval of `offline_access`, both `refresh_token` and `refresh_token_expires_in` are missing. The ID, such as `ocon_01HV9Z`, comes only from the `authorization_code` grant, in `connection_id`.